**Q: What exactly is a Claude Desktop "deployment configuration", and can I tell when someone in our org changes it?**

It is an organization-level configuration that an administrator creates or replaces. It tells members' Claude Desktop apps which inference provider to use and which desktop policies apply. Whenever an administrator creates or replaces it, the Compliance API activity feed records an activity of type `claude_desktop_deployment_configuration_updated`, whose object name is `ClaudeDesktopDeploymentConfigurationUpdated`. The first creation and later replacements use this same type. To list those changes, query the feed with a type filter, and keep paging until `has_more` is `false`:

```
GET /v1/compliance/activities?activity_types[]=claude_desktop_deployment_configuration_updated
```